**Lint rules for requests that use Claude's code execution tool**

These rules suit a team that checks Claude API request bodies and response handlers before merging. The code execution tool gives Claude a sandboxed container for commands and files.

**Rule CE1: the tool name is not free text.**
Flag: `{"type": "code_execution_20250825", "name": "sandbox"}`
Accept: `{"type": "code_execution_20250825", "name": "code_execution"}`
Reason: `name` must be `code_execution`. The `type` field selects the version, and the tool needs no parameters beyond those two.

**Rule CE2: declare the tool once.**
Flag separate entries for shell access and file editing. The one entry already grants both sub-tools: `bash_code_execution` for shell commands, and `text_editor_code_execution` for viewing, creating and editing files, code included.

**Rule CE3: match sub-tool names in handlers.**
A `server_tool_use` block, which records a command Claude ran, is named after the sub-tool. This Python SDK handler follows the rule:

```python
SUB_TOOLS = {"bash_code_execution", "text_editor_code_execution"}

calls = [
    block for block in response.content
    if block.type == "server_tool_use" and block.name in SUB_TOOLS
]
```

Here `response` is the return value of `client.messages.create`.

**Rule CE4: `container` lives at the top level.**
Flag a container ID placed inside the tool entry. After Claude runs code, the response exposes a top-level `container` object containing `id` and an `expires_at` timestamp. Continuing in that container means passing the `id` as the request's top-level `container` parameter.

**Rule CE5: persist `expires_at` beside `id`.**
An expired container cannot be reused, and referencing it produces an error. The recovery is to repeat the request with `container` omitted, which provides a new container.